How many beta headers does it take to have a Claude agent iterate on a deliverable until a grader accepts it? One is listed as required. The capability is called outcomes, it belongs to Claude Managed Agents on Claude Platform, and its status is beta regardless of model. The required header value reads `managed-agents-2026-04-01`, and a developer adding an outcome to a session has no second header listed to supply.